**`starting_date` on Get Chat Project Usage**

`starting_date` sets the inclusive start of a date range on the Claude API's beta Get Chat Project Usage endpoint (Claude Enterprise plan, `read:analytics` scope). It takes a UTC date in YYYY-MM-DD format, no earlier than 2026-01-01, and is used instead of `date`. Sending it enables rollup mode, which returns one row per entity aggregated over the whole range. Addable counters are summed across days, but a distinct count is never summed where summing could double-count.

```
GET /v1/organizations/analytics/apps/chat/projects?starting_date=2026-03-01
```